A woman who sells handmade ceramics through a WordPress shop sees plenty of visitors each week but few orders. She suspects people are leaving somewhere between the product page and payment, and she cannot tell where.

WooCommerce Sales & CRO - Automations.app, a plugin listed in the Claude marketplace, addresses this question. It audits a Woo store, meaning one built on WooCommerce, to find where shoppers drop off. The audit works from the store's URL, so the web address of her ceramics shop is the thing to supply. CRO in the plugin's name stands for conversion rate optimization. The listing is at https://claude.com/marketplace/plugins/woocommerce-sales-cro-automations-app.